An auto parts store has only 20 sets of a popular brake pad on the shelf, selling 5 a day, but 100 more arrive on Thursday. The counter manager asks whether this is an emergency. The inventory-planner skill in Anthropic's small-business plugin answers with days of cover, the number of days that stock will last:

```
days_of_cover = (stock_on_hand + units_on_order) ÷ stockout_velocity
```

Here `stockout_velocity` is the higher of the 7-day and 28-day daily sales rates. With the inbound units, cover is (20 + 100) ÷ 5, or 24 days, rather than 4. Inbound stock counts because, as the skill puts it, an item with 4 days on the shelf and a pallet landing Thursday is not about to stock out, and flagging it as urgent teaches the owner to ignore the urgent list.